**Searching for the model where it has left beta**

The developer of a museum audio-guide app wants Claude to fetch exhibit records from a remote tool server without writing client code. She noticed a beta label on that capability and is now comparing models, hoping that a newer one has it without the label.

The capability is the MCP connector, which joins the Messages API directly to remote Model Context Protocol (MCP) servers. No model choice removes the label, because the connector is in beta on every model. Model choice doesn't block access either: all models are supported, among them `claude-opus-5-6`, `claude-sonnet-5-6` and `claude-haiku-5-5`.

Through the Messages API, it is offered in beta on the Claude API, Claude Platform on AWS, Claude Models on Google Cloud (Anthropic managed), and Microsoft Foundry. She can pick a model on other grounds and send a beta header such as `mcp-client-2026-11-21`, which all four accept.